The Remote Control switch in Claude Code admin settings also reaches sessions that are already connected. When an Owner on a Team or Enterprise plan turns Remote Control off, connected sessions running Claude Code v2.1.286 or later disconnect too. Each session disconnects the next time it refreshes the organization's policy, which happens about once an hour.